`Repositories` is the C# and Go spelling of `repositories`, the field that holds a Claude Tag Bundle's write access list of GitHub repositories. A second field holds the Bundle's read-only list: `read_only_repositories`, spelled `readOnlyRepositories` in Java and PHP and `ReadOnlyRepositories` in C# and Go. The two lists are separate, and the level of access depends on which one holds an entry. Both fields belong to the Claude Tag API, which is in beta and open to Claude Enterprise organizations only.